Three complete example plugin structures, each at a different level of complexity, are collected in `references/example-plugins.md`. The exact format of a given plugin component, whether a skill, an agent, a hook, MCP, a legacy command or CONNECTORS.md, is specified in detail in `references/component-schemas.md`. Together these are the two reference files of create-cowork-plugin, the skill in Anthropic's knowledge-work-plugins GitHub repository that guides users through making a new plugin in Claude Cowork.